**How long a Claude Tag weekly digest routine runs**

A Claude Tag weekly digest routine is scheduled work in which Claude posts a status summary in a team's channel. Once set up, it continues on its schedule. A routine set for Fridays posts the digest every Friday, and it goes on doing so until someone in the channel changes the routine or pauses it. The original request does not need to be sent again from week to week.